After an admin sets a member's spend limit override in a Claude Enterprise organization, the response shows what was stored. It reports whom the limit covers (`scope`), the value in minor currency units (`amount`, such as `"75000"`), the billing currency (`currency`, such as `"USD"`), the recurring window (`period`, `"monthly"`), and when the row was created and last changed (`created_at`, `updated_at`). The row's `id` begins with `spl_`. This object has `type: "spend_limit"` and comes back from `POST /v1/organizations/spend_limits` in the Spend Limits API, which only Claude Enterprise organizations can call.